A freelance developer is writing a Python script that turns a client's recorded webinars into text before Claude drafts questions about them. She has her speech-to-text key but is unsure which classes to import and how to authenticate.

The Claude Cookbook's Deepgram notebook, published April 10, 2024, shows the setup using the `deepgram-sdk` package for Deepgram, the transcription service:

```python
from deepgram import DeepgramClient, FileSource, PrerecordedOptions

DG_KEY = "🔑🔑🔑 Your API Key here! 🔑🔑🔑"
deepgram = DeepgramClient(DG_KEY)
```

Each of the three imports has a job. `DeepgramClient` creates the client, and it takes her personal Deepgram API key, held in `DG_KEY`, as its argument. `FileSource` is the type annotation on the payload that carries the audio bytes. `PrerecordedOptions` holds the transcription settings. The `deepgram` object created here is the one that later makes the `transcribe_file` call.